A ✓ beside an integration has to be earned by a live test: a call to a simple MCP tool like a list or search must return successfully. An entry in `.mcp.json` is not enough, because it shows only that a connector is "available," whereas "connected" means the connector is responding. Mixing up those states destroys trust, according to the file that sets this rule for Claude, the cold-start-interview skill of the regulatory-legal plugin in anthropics/claude-for-legal.